**How do I know the stored token is good?**

An accepted save will not tell you. An expired or wrong token goes into a Claude Managed Agents (beta) vault, the credential store that sessions draw on, as readily as a correct one, whatever the credential type. The first evidence arrives when a session actually runs with that vault attached and an invalid value surfaces as an error. The rule at work is that vault credentials are stored as provided and go unvalidated until session runtime.